**Q: We've run agents on one shared key for a while, and pulling access for just one of them has meant swapping the key for everybody. My understanding is that Workload Authorization Grant fixes this. Correct?**

That's right. Workload Authorization Grant (WAG), an open standard built on OAuth, issues each agent its own short-lived credential. According to Anthropic's December 8, 2026 changelog entry, this lets you cut off a single agent without replacing a shared key. Separate credentials bring a second benefit as well: you can trace each agent across your systems. As of that announcement, WAG is in public beta for Claude Tag and in private beta for Claude Managed Agents, where you can request access.